A doctoral student studying AI in schools would like to examine how a model developer defines a good lesson, borrow those definitions for her own study, and know whether they are likely to change. She can do the first two with the rubrics in the GitHub repository anthropics/k12-teacher-skills, and she should expect the third.

Learning Commons and Anthropic publish these rubrics openly so that other developers, researchers and AI-in-education practitioners can inspect the standards, reuse them and help improve them. The two organizations call the rubrics a "living framework." They say the criteria are grounded in extensive literature review and expert input, and that they intend to revise them as the field learns more and receives feedback. The criteria she reuses today may thus differ from a later version.